**In the TypeScript SDK, is it `skillId` or `skill_id` when I add skills to a Managed Agents agent? A full call would help.**

It is `skill_id`, with the underscore. In Claude Managed Agents, skills (reusable packages of domain expertise) go in the `skills` array of the object passed to `client.beta.agents.create`, and you await the call:

```ts
const agent = await client.beta.agents.create(
  {
    name: "Financial Agent",
    model: "claude-opus-5-6",
    system: "You are a financial analysis agent.",
    skills: [
      { type: "anthropic", skill_id: "xlsx" },
      { type: "custom", skill_id: "skill_abc123", version: "latest" },
    ],
  }
);
```

This `claude-opus-5-6` agent gets Anthropic's pre-built Excel skill by its name, `xlsx`, plus a custom skill identified by its Skills API ID at version `"latest"`. Agent creation uses the `managed-agents-2026-04-01` beta.